Someone opening an archive long after an export needs to trace each stored item back to the call that produced it. For data taken from Anthropic's Compliance API, save each exported record with the endpoint it came from, the query parameters used, the time of the run, and a hash of that record's content. These four values together are called provenance metadata, and they are what preserves chain of custody for the export.